Scanning the Messages calls of a parts-lookup bot, a developer at an elevator-maintenance firm hunts for a flag that would add safeguards to technician questions only, while a nightly tagging job skips them. Both share one workspace.

Enterprise Frontier Safeguards (EFS), in beta on Claude Platform, isn't switched per request or per model. It is turned on for a workspace in the Claude Console, and from then on it covers all requests there, whichever Claude model they call. The way to split traffic is to use two workspaces: the lookup bot goes in one with EFS on, and the tagging job goes in one without it. The bot can't live in the Default Workspace, because that workspace can't use EFS.